# Comparing Three Learning Paths for the Zoom Meeting SDK for Windows

The zoom-meeting-sdk-windows skill, in the partner-built Zoom plugin of Anthropic's knowledge-work-plugins repository, sets out a reading order for three skill levels.

| Level | Who it is for | First | Second | Third |
|---|---|---|---|---|
| Beginner | Never used the Zoom SDK | Read SDK Architecture Pattern | Follow Authentication Pattern to join a first meeting | Consult Common Issues on hitting problems |
| Intermediate | Familiar with SDK basics | Deep dive into SDK Architecture Pattern | Learn Raw Video Capture | Use Interface Methods as reference |
| Advanced | Building production bots | Study SDK Architecture Pattern | Master Windows Message Loop | Reference SDK headers directly |

All three paths open with the same document, which matches how the skill describes the SDK. Each feature, it says, follows one 3-step pattern, with singleton controllers (one shared instance each) and event listeners built on the observer pattern (they are notified of events). The skill holds that once the pattern is learned, any feature can be implemented.

The second steps differ. Beginners and intermediate developers move to working-code examples: JWT authentication for the former, and video capture with YUV420, covering recording versus streaming, for the latter. The skill's other examples address SDK-rendered video containers for custom UI, breakout rooms, richly formatted chat, live transcription and closed captions, local MP4 recording with a permission flow, screen share raw data capture, and sending raw data through a virtual camera, microphone or share.

Advanced developers move instead to a troubleshooting document in order to understand async callback flow. The skill says the message loop is mandatory because SDK callbacks travel through the Windows message pump. When the loop is absent, they sit in the queue without firing.